To lint, format and validate work ahead of a commit to anthropics/claude-cookbooks, a contributor runs `uv run ruff check skills/ --fix`, `uv run ruff format skills/` and `uv run python scripts/validate_notebooks.py`. Actually executing a notebook is left to the contributor's choice and cannot be done without an API key. The guide's example, which writes to `test_output.ipynb`, is `uv run jupyter nbconvert --to notebook --execute skills/classification/guide.ipynb --ExecutePreprocessor.kernel_name=python3 --output test_output.ipynb`. These are the pre-commit steps listed in the Claude Cookbooks CONTRIBUTING.md.